`server-side-fallback-2026-07-01` gives a Claude API fallback credit token (beta) extra flexibility. If the refused request carried this beta, the retry can leave out `thinking`, `output_config.effort` or `output_config.task_budget` when the fallback model rejects that value. Remove the field and don't substitute another value. With any other token, a setting that the fallback model rejects leaves no valid retry, apart from effort and speed, so retry without the token.